**The disableAutoUpdates policy set to 1 in Claude Desktop for Windows**

`disableAutoUpdates` is the policy that hands version control of Claude Desktop for Windows to an MDM (device management tool). An administrator on a Team or Enterprise plan sets it to `1` and then pushes new MSIX builds through the MDM on the organization's own schedule. Without this setting, the app checks for updates about every four hours and applies them automatically, whatever version the MDM assigned.